Dated tags such as `march-build` fill the registry of a small accounting-software shop, and the developer of its receipt-sorting agent is about to invent another one for the images she's building.

Self-hosted Claude Managed Agents on Kubernetes doesn't leave the tag open. Both of its Helm charts expect images whose tag is the release's version, which appears in the release archive's name after the `v`. She sets three shell variables before building anything:

```bash
REGISTRY=us-docker.pkg.dev/my-project/cma
TAG=1.2.3
PLATFORM=linux/amd64
```

All three values above are examples to replace. `REGISTRY` is a registry that the cluster can pull from. `TAG` is the version taken from the archive's name. `PLATFORM` is the architecture of the cluster's nodes, so she checks the nodes before choosing it.